**Rust SDK for Claude: safe to take minor version bumps?**

Not without checking them first. The Rust SDK for the Claude API is in public beta, as Anthropic announced on December 16, 2026, and Anthropic warns that before version 1.0, minor releases may include breaking changes. A breaking change is one that can stop existing code from working until you update it. Until the SDK reaches 1.0, a minor release of the `anthropic` crate therefore carries no promise of compatibility with code written against an earlier release.